After a troublesome upgrade, Tomasz redeploys last month's image of the service that routes his studio's Claude Code traffic. The container fails at startup, although the same image used to run fine.

With Claude apps gateway, a prior binary can fail to boot when `gateway.yaml` contains a config key that a later release added. Before rolling back, Tomasz should remove every such key. Two cases need extra care:

- **A policy's `code` key:** change it back to `cli` instead of deleting it.
- **An upstream's `groups` key:** an upstream is the provider that the gateway forwards model requests to. Removing only `groups` from it leaves that upstream open to every developer, so deleting that one key isn't a complete cleanup.

The database needs no matching edit, since a prior binary ignores schema migrations that it doesn't know.